**Q: Our overnight export folder was unreachable. Does the morning pulse in Claude for Manufacturing just give up?**

No. The `morning-plant-pulse` skill, which builds the overnight production report in the Claude for Manufacturing plugin, tells Claude to run connector-only when the export folder is unavailable. That means working from whichever live connectors are in place, such as NetSuite, Infor M3 or a maintenance-system connector. Claude is also told to name every tab that could not be built, so the reader knows what is absent. The skill's rule on this is blunt: "Never treat a missing tab as empty." Note that the plugin is a reference implementation that is not actively maintained or monitored, and it is provided AS IS, without warranty.